`MessageCreateParams` describes a Claude API message request in the Anthropic Java SDK. Its builder sets the model, the token limit and a user message. Passing the built object to `client.messages().create(params)`, where `client` is an `AnthropicClient`, sends the request and returns a `Message`. Both types are imported from `com.anthropic.models.messages` for this non-beta path.

```java
import com.anthropic.models.messages.MessageCreateParams;
import com.anthropic.models.messages.Message;

MessageCreateParams params = MessageCreateParams.builder()
    .model("claude-opus-5-6")
    .maxTokens(16000L)
    .addUserMessage("What is the capital of France?")
    .build();

Message response = client.messages().create(params);
```